**Allowed link URIs in a Connectors Directory submission**

Allowed link URIs are an optional list of link targets that a connector author submits to the Claude Connectors Directory. The list applies to connectors that use the `ui/open-link` capability to open URLs in the user's browser or native apps. Claude uses it to suppress the **Open external link** confirmation prompt for declared destinations. A link to an undeclared web destination still works, but the user must confirm first. With no list, a prompt appears each time the connector opens a web link.